**Heredoc works for agent create but not for session create?**

*Experienced with the Anthropic `ant` CLI. `system: "@./prompt.txt"` in a heredoc loads fine on `ant beta:agents create`. Can I nest the same thing under `agent:` in the body for `ant beta:sessions create`?*

No. A stdin body can't load a file into some nullable strings that sit inside an object, and `agent.system` on `beta:sessions create` is one of them. Claude would receive the literal path as text instead of your prompt.

Move the whole object out of the body and pass it as a structured flag, where the `@` reference is expanded:

```sh
--agent '{type: agent_with_overrides, id: agent_01..., system: "@./prompt.txt"}'
```

Drop `agent` from the stdin body when you do this. An object set in both the body and flags can resolve differently depending on the `ant` version.